**Deciding which way to scale each value in a desktop driver**

Direction of travel settles the conversion. Values arriving from Claude are scaled up or down to display pixels before the action: each `coordinate`, each `start_coordinate`, and, by the same factor, a `zoom` `region`. The value going back, the pointer position from `cursor_position`, is scaled to screenshot pixels. A click or scroll that has no `coordinate` targets the cursor, so skip it. For the beta computer toolset in Anthropic's Python SDK, the incoming arithmetic inside a `to_display` helper is:

```python
SCREENSHOT_SIZE = (1280, 720)
DISPLAY_SIZE = (2560, 1440)

x, y = coordinate
width, height = SCREENSHOT_SIZE
point = x * DISPLAY_SIZE[0] // width, y * DISPLAY_SIZE[1] // height
```

TypeScript drivers do the same with `Math.floor`.